# Code review: a response parser written for extended thinking

A pull request moves a Python service on Claude Sonnet 4.6 from extended thinking (`thinking.type` of `"enabled"` with `budget_tokens`) to adaptive thinking (`thinking.type` of `"adaptive"`). The request is updated, but the parser for the Messages API response is unchanged:

```python
answer = response.content[1].text
```

**Comment 1: the index assumes a thinking block comes first.** Under extended thinking, Claude thinks at the start of each assistant turn, and this line relied on that to find the text in position 1. Adaptive thinking behaves differently: Claude thinks when the request calls for it, and some responses contain no thinking block at all. Select blocks by their type:

```python
for block in response.content:
    if block.type == "text":
        print(block.text)
```

This loop works whether or not thinking is present.

**Comment 2: any validation of turn structure needs loosening.** If the service checks that the final assistant turn opens with a thinking block, that check encodes an extended thinking rule. With adaptive thinking the final assistant turn may begin with a block of any type.

**Comment 3: revisit assumptions about forced tool use.** Forcing a tool call returns an error under extended thinking. Under adaptive thinking the outcome depends on the model, so confirm the behavior for the specific model before relying on it.

**Comment 4: plan for the thinking display.** Should this service show thinking text to users and later move to a Claude 4.7 or later model, such as Claude Opus 5.6, it must set `display` to `"summarized"`. Until that is set, those models return thinking text that is empty.